A finance-minded engineer at a travel-booking startup is building a spreadsheet that estimates what a broken cache costs. The sheet uses one penalty figure for every Claude model, and that assumption is wrong.

With Claude prompt caching, an invalidated prefix is written at 1.25x the input price (5-minute cache) instead of being read. Read prices differ by model, so the penalty does too. At list prices:

| Model | Cache read (x input price) | Write cost relative to a read |
| --- | --- | --- |
| Claude Fable 5.2, Claude Mythos 5.2, Claude Fable 5.1, Claude Mythos 5.1 | 0.025x | 50 times |
| Claude Opus 5.5, Claude Sonnet 5.5 | 0.05x | 25 times |
| Claude Haiku 5.5 | 0.1x | 12.5 times |

The spreadsheet needs a ratio per model. A miss on Claude Fable 5.2 multiplies the cost of the affected tokens by 50, while Claude Haiku 5.5 multiplies it by 12.5.